**I always pictured Claude on Bedrock's runtime endpoint as bare text in, text out. Do citations, thinking or structured outputs actually work there?**

They do. Amazon Bedrock's `bedrock-runtime` endpoint, which serves the `InvokeModel` and `Converse` APIs, supports the Messages API, thinking, citations, structured outputs and prompt caching. Prompt caching carries one limit: you must use explicit cache breakpoints, because automatic caching through the top-level `cache_control` field is not supported on this endpoint. For a feature outside this list, open its page from the Claude Platform features overview and read the Availability section, where this endpoint appears as Amazon Bedrock (`bedrock-runtime`).